**Testing an MCP server without connecting it to Claude**

Basic checks on a Model Context Protocol (MCP) server do not require connecting it to Claude or to any other application. Skipping that wiring speeds development up and keeps it focused, and the more complex the servers being built, the more essential a standalone way to test them becomes. For servers written with the Python MCP SDK, the built-in, browser-based MCP Inspector fills that role.